Subagent tokens do not need to be added to a prompt's figure in a Claude Code usage report, because the analyzer has counted them already. Task-notification continuations are handled in a similar way, being folded into the prompt they originated from. Anthropic's session-report skill states both points about one part of its analyzer's JSON output, the section named `top_prompts`.